**Default values of `enabled` across browser members**

`enabled` is the per-member switch in `configs` that determines whether Claude is offered a given member of the browser use tool (`browser_toolset_20260801`, Claude API). Its default depends on the member. For `javascript_exec`, `file_upload`, `read_console` and `read_network`, known as the optional members, it starts as `false`. For every other member, including `navigate`, `left_click` and `screenshot`, it starts as `true`. Turning on network reads therefore takes an explicit setting:

```json
{
  "type": "browser_toolset_20260801",
  "configs": { "read_network": { "enabled": true } }
}
```